Claude Fable 5 is not the default model in Claude Cowork, Anthropic's agentic AI system for knowledge work. A user who wants it has to select it. As of July 16, 2026, when Anthropic published its article "Working with Claude Fable 5 in Claude Cowork," the default model in the product was Claude Sonnet 5.